**Five mistaken beliefs about agents built in the Claude Console**

Each claim below concerns Claude Managed Agents and its visual agent builder in the Claude Console.

**"I need working code before I can experiment with an agent."** The order runs the other way. The builder at platform.claude.com/workspaces/default/agents/create/ exists so that a developer can create an agent, test it and adjust its configuration interactively before writing code.

**"An agent made in Console can only be used in Console."** It can be run from code with the API. The developer copies two values out of Console, the agent ID and the environment ID, and references both when creating sessions.

**"I will have to work out the API call for my settings by hand."** Console shows the equivalent API request while the agent is being configured. Once the setup is satisfactory, that request can be pasted into a code base.

**"The beta label is only for the newest models, or only for one platform."** The builder is in beta whichever model is selected. Managed Agents has beta status on the Claude API and the same status on Claude Platform on AWS.

**"A session's transcript goes away when the conversation stops."** Sessions are stateful resources, and a transcript persists until you delete it. Managed Agents, which covers the `/v1/agents`, `/v1/sessions` and `/v1/environments` endpoints, is not eligible for zero data retention (ZDR). The single exception is self-hosted Managed Agents under Legacy ZDR.